MT Newswires is a plugin listed in the Claude marketplace on claude.com. In that listing, MT Newswires describes itself as a "Trusted real-time global financial news provider." The plugin is built around an MCP server, which supplies financial news from the company's global newsroom and exposes it through a set of named tools. The word "trusted" is the company's own characterization of its service.